Oksana built a Claude Code plugin in a folder on her laptop and has a config file describing an MCP server. She wants every parallel task she hands out today to have both.

Agent view, the Claude Code screen for dispatching and managing background sessions (in research preview), handles this at launch. `claude agents` accepts the same configuration flags as `claude` for loading settings, plugins, MCP servers, and additional directories:

```bash
claude agents --plugin-dir ./my-plugin --mcp-config ./servers.json
```

Agent view applies three flags to itself: `--settings`, `--setting-sources`, and `--plugin-dir`. It also passes every configuration flag through to the sessions dispatched from it. Each task Oksana types into that view therefore starts a session in which her plugin and her MCP server are available.